### Giving event polling a fixed amount of time

A batch step that may spend at most ten minutes watching a Claude Managed Agents session needs a limit on total elapsed time, which the per-chunk read timeouts of `requests` and `httpx` cannot give. Python offers two routes. Loop code can record a deadline and bail out once `time.monotonic()` passes it. Alternatively, the polling work can be handed to `asyncio.wait_for()`, as here, where `poll_events` is a coroutine you write.

```python
import asyncio

async def main() -> None:
    await asyncio.wait_for(poll_events(session.id), 600)
```